**Moving the review's beta value into the InvokeModel body**

Tomasz, a platform engineer at an insurance firm, forwards every incoming header untouched from his gateway to Amazon Bedrock and assumes that is enough. His Claude Desktop users still get no provider decisions on risky actions.

His gateway uses the InvokeModel format, and in that format Bedrock takes beta values from the `anthropic_beta` field in the request body, not from the `anthropic-beta` header. Claude Desktop sessions that ask for the provider's Auto mode review put one of two values in that header: `dangerous-tool-use-2026-09-03`, or `dangerous-tool-use-2026-10-15` in newer versions of Claude Code. A request carries one or the other. Tomasz needs a rule that inspects each request's `anthropic-beta` header and, when either value is there, places that same value in the `anthropic_beta` body field before forwarding to Bedrock.